Claude Sonnet 4.5 (`claude-sonnet-4-5-20250929`) is retired on Anthropic-operated platforms, including the Claude API, so requests to it fail there. Anthropic deprecated it on September 30, 2026, notifying the developers who used it, and the retirement took effect on November 30, 2026. The recommended replacement is `claude-sonnet-5-6`. For migration steps, use the Claude Sonnet 5.6 migration guide.